**The `document` block inside `web_fetch_result`**

In the beta Claude Messages API (`POST /v1/messages`), the `document` block is the `content` of a `web_fetch_result`, the block the web fetch tool returns. Its `source` is a PDF (`type: "base64"`, `media_type: "application/pdf"`) or plain text (`type: "text"`, `media_type: "text/plain"`), and both variants have a `data` string. `title` may be null, and so may `citations`, a configuration whose `enabled` flag defaults to `false`.

```json
{
  "type": "document",
  "source": {"type": "text", "media_type": "text/plain", "data": "..."},
  "title": null,
  "citations": {"enabled": false}
}
```